**Briefing for organization admins: Claude Code 2.1.340**

Claude Code is Anthropic's agentic coding tool for the terminal and IDE. Its 2.1.340 release gave the people who administer it for an organization several new controls and records.

**Effort level.** Managed settings, the settings an admin applies to an organization, gained a key named `lockedEffortLevel`. With it, admins can lock the effort level for their organization.

**Sign-in for Vertex AI.** The `/login` command gained Google sign-in. It applies to organizations that meet two conditions: they use Vertex AI, and they are managed in Anthropic's Enterprise Admin Console. For those organizations, the Google sign-in is used instead of each person's own gcloud credentials.

**Gateway enforcement.** The gateway received an option called `managed.require_loaded_settings`. It refuses requests from people whose Claude Code hasn't loaded the organization's settings.

**Gateway audit events.** These events now include sign-ins, and they carry the IP address and user agent of each request.

**A dated deadline.** Claude Desktop stops accepting four settings on December 17, 2026, and `chatTabEnabled` is one of them. From 2.1.340 the gateway shows startup warnings for these four settings.

**Slack activity.** The same changelog entry covers Claude Tag, which is Claude in Slack. On Enterprise plans, the Compliance API now holds a record, with Slack IDs, when Claude is first added to or used in a Slack channel.